**`/update-config` in Claude Code**

`/update-config [request]` is a bundled Claude Code skill for changing settings by describing them. You state the change you want, such as allowing a command, setting an environment variable or adding a hook, and Claude edits the matching `settings.json` file. It is not meant for options such as theme and model; use `/config` for those.

```
/update-config allow the command npm test
```